Adding citations to an existing file, adjusting how compaction is set up, or swapping the model that the code references all count as work on a Claude feature or model reference. The same goes for changes to memory, files, batch, tool use, adaptive thinking, and prompt caching. Each such addition, modification, or tuning brings in Anthropic's API reference without a manual command, through automatic activation of the Agent Skill named `claude-api`.